**Q: After upgrading the Anthropic Python SDK to 1.2.0, `client.beta.files` returns differently shaped objects. Bug?**

That change is intended. In Python SDK 1.2.0, `client.beta.files` and `client.beta.skills` no longer send the `files-api-2025-04-14` and `skills-2025-10-02` beta headers. They now return the same shapes as `client.files` and `client.skills`.

The same change shipped in TypeScript SDK 0.122.0, Go SDK 1.68.0, Java SDK 2.59.0, Ruby SDK 1.67.0, and C# SDK 12.44.0, announced August 27, 2026. The beta shapes still exist: any request that continues to send those beta headers keeps receiving them.